**Two lines of output and nothing else. Did the load even run?**

*Hi all, I test-loaded a self-hosted Claude Managed Agents backup on Docker Compose and was waiting for some kind of "success" message. I got `DROP DATABASE`, then `CREATE DATABASE`, then my prompt came back.*

That output is the successful result. The Compose test command drops any earlier `_restored` test database, creates a new one, and loads the backup into it. A good load shows these two lines with no error after them:

```
DROP DATABASE
CREATE DATABASE
```

If an error had appeared, you would fix its cause and run the same command again. The command begins with `DROP DATABASE IF EXISTS`, so it recreates the test database on each run. Delete the `_restored` database when you've finished.